**A `404` when listing RBAC Groups with Claude Code managed settings**

A `404` from `GET /v1/organizations/claude_code/managed_settings/rbac_groups` can occur even when the path is correct. Two conditions cause it: the organization has not been enabled for the Claude Code Managed Settings API beta, which is limited to Claude Enterprise organizations, or the request lacks the mandatory beta header. To rule out the second cause, confirm that each call, including every follow-up page, sends this header:

```
anthropic-beta: ce-claude-code-managed-settings-2026-10-06
```